Three consultants at the same firm compare notes and find that their Claude spending caps differ, and one has no cap at all. Their operations manager, Ifeoma, wants to trace why.

On a Claude Enterprise plan, a member's effective spend limit is resolved in a fixed order:

1. Individual limit. If one is set for the member, it applies no matter which groups they are in.
2. Group limit. Without an individual limit, the member's groups are checked. When several have spend limits, the Multi-group spend limit setting decides whether the higher or lower one applies.
3. No limit. A member with no individual limit and no group with a spend limit has no spend limit applied.

The uncapped consultant falls into the third case. Ifeoma can add him to a group with a limit or give him an individual one.